**Q: Which devices support the balance-hiding option in Claude's Personal Finance? I switch between a laptop and an Android phone.**

Privacy mode, the option that hides balances in Claude's Personal Finance beta, works on the web, on desktop, on Android 13 or later, and on iPhone with the latest version of the app, according to the Claude changelog entry of December 18, 2026. Your laptop is covered through the web or desktop. For the Android phone, check that it runs Android 13 or a newer release. On iPhone, the stated condition is the latest version of the app.